One-to-one direct messages with Claude in Slack fall outside the steps that make Claude Tag off by default, although group direct messages are turned off by them. An administrator who also wants to limit one-to-one conversations, or the shared channels of an Enterprise Grid, needs separate guidance. That guidance appears in the Claude Tag documentation under the title "Limit Claude Tag to specific channels."